**Q: So my bot recorded a `.pcm` file from a Zoom Video SDK session on Linux, and I'd love to hear it and maybe send a teammate an MP3. What settings do I use?**

The Video SDK Linux guide in the Zoom plugin describes captured raw audio as 16-bit PCM at 32 kHz, mono. Play it with ffplay:

```bash
ffplay -f s16le -ar 32000 -ac 1 output/audio/mixed_audio.pcm
```

Convert it to MP3 with ffmpeg:

```bash
ffmpeg -f s16le -ar 32000 -ac 1 -i audio.pcm output.mp3
```

Both commands use the same three options to describe the input: `-f s16le` for the 16-bit PCM format, `-ar 32000` for the 32 kHz rate and `-ac 1` for the single channel.